**Q: We've got some skills written up and I'm trying to figure out how they actually get into a Claude Managed Agents agent. Is there only one route?**

There are two routes in Claude Managed Agents (beta). The first is to attach skills through the agent's `skills` array (`Skills` in the C# and Go SDKs) when you create the agent. In Python, one entry of that array looks like this:

```python
skills=[{"type": "anthropic", "skill_id": "xlsx"}]
```

The second route is to load skills from a GitHub repository mounted on the session. Those skills need no upload and no entry in the `skills` array.

Amazon Bedrock works differently: agents there get skills from folders, without the Skills API or a GitHub repository.